Three developers at a tutoring company keep changing their hosted agents by hand, and nobody remembers which ID belongs to which agent. Their lead wants the definitions kept as files in the team's repository, reviewed like other code.

The `ant` command-line tool, version 1.30.0 or later, handles this for Claude Managed Agents with one command:

```bash
ant apply
```

It reads files in a repository and creates or updates the resources they describe: agents, environments, skills, memory stores and deployments. It then records the IDs of those resources in a lockfile named `claude-lock.json`. That lockfile is meant to be committed, so the IDs sit in version control beside the definitions and every teammate who pulls the repository sees the same ones. Before adopting it, each developer should check that their installed `ant` is at least 1.30.0.